**Q: Isn't the whole point of Claude for Law School Clinics to do the legal analysis for students, so cases move faster?**

No. The design principle stated in the README of Anthropic's plugin reads: "It accelerates the non-educational parts. It preserves the analytical work." The speed is meant to come from cutting the time cost of everything around the lawyering, such as intake write-ups and status updates, while the reasoning stays with the student. The README claims two results from this. The same students and professor serve meaningfully more clients, and students spend more of their time on the analysis and strategy that make clinical education worthwhile.